**Q: A colleague told me interceptors were already an official MCP primitive when the working group launched. True?**

Your colleague got ahead of the process. When the MCP Interceptors Working Group's charter was issued on 2026-04-21, interceptors were a proposal. SEP-1763, titled "Interceptors", is the proposal that motivates the group, and the charter showed it in Draft status with its champion still to be determined. Getting an accepted SEP that defines the primitive (validators, mutators, lifecycle event hooks, and trust-boundary-aware chain execution) was listed as a success criterion, meaning a goal still ahead. So on that date interceptors were not an accepted Model Context Protocol (MCP) primitive. The proposal is tracked at https://github.com/modelcontextprotocol/modelcontextprotocol/issues/1763.